**From launch to spend caps: a Claude Enterprise sequence**

This sequence follows Anthropic's August 2026 guidance for Claude Enterprise admins and shows where hard spend caps, which are ceilings on usage, belong in a rollout.

**At the start.** Anthropic generally suggests taking the cost controls in order: access gating first, model controls second, and hard spend caps last. The stated reason is that a sensible limit is hard to set before an organization has seen a month of real usage.

**While usage accumulates.** Admins can follow what is happening through analytics chat, which accepts questions about the organization's usage in plain language and removes the need to pull a full report. "Who are our top spenders this month?" is one of Anthropic's examples.

**Once the baseline is known.** This is the point at which Anthropic advises setting hard spend caps. A cap may cover the full organization, individual users, or a group. When it is applied to a group, each member gets the limit. Caps bind right away.

**After caps are in place.** Claude Enterprise gives admins three ways to keep up with members and their limits:

- automate the review of spend limit increase requests;
- identify members close to their spend limit;
- find members with rapidly changing usage.

**Over a longer period.** Analytics chat also handles questions about trends. Anthropic's second example is "Which team's usage grew fastest this quarter?"